# Content blocks: how a Claude API message carries an image or a PDF

Claude can answer questions about pictures and documents as well as typed text. Given a sales chart, it can name the month with the highest sales. Given a contract, it can find the refund deadline. On the Claude API, the file travels in the same request as the question about it.

A message's `content` field takes one of two shapes. The first is a single string, which the API reads as text. The second is a list of content blocks, where a block is one labeled piece of the message. A question about a file needs the list form with two entries: a block for the image or PDF and a block for the text.

Every block has a `type` field that tells the API what the block contains:

| What you send | `type` value | Name of the block |
|---|---|---|
| Text | `"text"` | text block |
| A JPEG, PNG, GIF or WebP image | `"image"` | image block |
| A PDF | `"document"` | document block |

Order within the list matters. Claude tends to give better answers when the image or PDF comes first, so place the file's block ahead of the text block. In Python, a question about a hosted picture looks like this:

```python
content = [
    {
        "type": "image",
        "source": {
            "type": "url",
            "url": "https://platform.claude.com/docs/images/vision-example.jpg",
        },
    },
    {"type": "text", "text": "How many birds are in this picture?"},
]
```

The first entry is the image block, and its `source` field says where the picture comes from, here a public web address. The second entry is the text block with the question.